**I hold several patents. Would signing the Claude for Financial Advisors CLA license all of them to Anthropic?**

No. Section 3 of the Individual Contributor License Agreement (CLA) v2.2 for Claude for Financial Advisors limits the grant to patent claims you can license that are necessarily infringed by your contribution alone, or by its combination with the Work it was submitted to. "Work" means products Anthropic owns or manages. For those claims, you grant Anthropic and recipients of software it distributes a license to make, have made, use, offer to sell, sell, import, and otherwise transfer the Work. That license is perpetual, worldwide, non-exclusive, no-charge, royalty-free, and irrevocable except as Section 3 itself states.